A freelancer keeps one folder holding both a client's price-monitoring agent and assorted personal scripts. Before running a security review of the agent, built on Claude Managed Agents (beta), she wants to know exactly what gets looked at.

The `/claude-api managed-agents-secure` subcommand, part of the `claude-api` skill bundled with Claude Code, begins by fetching the guide "Secure your Managed Agents deployment". Next it reads the agent itself, the agent's recent sessions and scheduled deployments, and the environments and vaults those use.

It also looks locally. By default it searches the files in the current folder for text resembling a secret key, and it lists only the names of files that match. She can skip that search by asking the skill not to do it. Nothing is modified along the way.